**Which Agent SDK language has more hook events**

A team choosing between Python and TypeScript for the Claude Agent SDK should know that hook coverage differs. Hooks are callbacks triggered at defined moments of the agent loop, and TypeScript has extra events that Python lacks so far. The commonly used events work in either language. They cover tool calls (`PreToolUse`, `PostToolUse`), prompt submission (`UserPromptSubmit`), the agent finishing (`Stop`), subagents (`SubagentStart`, `SubagentStop`) and context compaction (`PreCompact`).